`agent.thread_context_compacted` tells a Claude Managed Agents (beta) client that the conversation history was compacted so that it fits the context window. Like `agent.thinking`, it describes how the agent is working and is not part of the answer. `agent.thinking` signals forward progress through extended thinking. It is purely a progress signal, and the thinking content is not included.